Five hundred lines is the ceiling meant to hold down context bloat in a skill's main instructions. An author nearing that length moves content into separate files, and each moved file needs a pointer left behind, along with a clear description of when it should be read. The pointer tells whoever reads the skill that the file exists and when it applies. This limit on the SKILL.md body, which should contain only essentials, is advice from skill-creator, the skill-writing guide in the anthropics/financial-services repository on GitHub.